# Runbook: passing work items to a Go environment worker

**Scope.** This runbook applies to self-hosted managed-agents workers built with the Anthropic Go SDK package `github.com/anthropics/anthropic-sdk-go/v2/lib/environments`. A worker is created by `environments.NewEnvironmentWorker(client, environments.EnvironmentWorkerOptions{...})`. For each session, it sets up the workdir and skills, runs your tools and keeps the work item alive until the session is done.

**Case 1: the worker finds its own work.** Call `worker.Run(ctx)`. It polls the environment, so you pass no item.

**Case 2: the `ant` command launches your process.** `ant beta:worker poll --on-work` sets these variables:

- `ANTHROPIC_WORK_ID`
- `ANTHROPIC_ENVIRONMENT_ID`
- `ANTHROPIC_SESSION_ID`
- `ANTHROPIC_ENVIRONMENT_KEY`

`worker.HandleItem`, which handles one item that is already claimed, falls back to them for empty `HandleItemOptions` fields:

```go
worker.HandleItem(ctx, environments.HandleItemOptions{})
```

**Case 3: your code iterates `environments.WorkPoller`.** Turn `AutoStop` off, then copy the values from each polled item. The session ID comes from `work.Data.ID`, while `work.ID` identifies the work item.

```go
worker.HandleItem(ctx, environments.HandleItemOptions{
	WorkID:         work.ID,
	EnvironmentID:  work.EnvironmentID,
	SessionID:      work.Data.ID,
	EnvironmentKey: environmentKey,
	WorkSecret:     work.Secret,
})
```

**Case 4: you take over from another process.** When a previous process has already sent heartbeats for the item, obtain the last `last_heartbeat` value it got and pass that value as `ExpectedLastHeartbeat` to `HandleItem`.

**Checks before deploying.**

1. A process that relies on empty options is started by `ant beta:worker poll --on-work`, or otherwise has the four variables set.
2. A hand-written poller loop has `AutoStop` disabled and passes `WorkSecret`.
3. A takeover path has access to the earlier process's most recent `last_heartbeat`.